**Loading another directory's skills from an Agent SDK program**

A program built on the Agent SDK may need the skills, command files, and agents stored in an extra directory's `.claude/skills/`, `.claude/commands/`, and `.claude/agents/` folders. It gets the behavior of Claude Code's `--add-dir` flag, since the SDK hands added directories over as that flag. The flag's conditions carry over too: the `project` setting source (enabled by default) is needed, and `--safe-mode`, bare mode, and a `strictPluginOnlyCustomization` policy narrow the result. The option to set is named `add_dirs` in Python and `additionalDirectories` in TypeScript.